To keep Claude API traffic flowing during a credential change, let the old and new methods overlap. Set up Workload Identity Federation alongside the existing `ANTHROPIC_API_KEY`, and verify that the rule matches the JWT your workload presents before touching the key. Unsetting the variable follows, then a check that federation wins. Only when the workload runs on its federated token is it time for the final step, deleting the key at `platform.claude.com/keys/api-keys`, the API keys page of the Claude Console.